`main.log` is the file where Claude Desktop on 3P records configuration parsing and connection lifecycle messages. It is the log to open when the local Microsoft 365 connector, the Microsoft 365 server that the app runs on each user's device, is missing from settings. That symptom means the connector's managed configuration entry was rejected during parsing, so look for a line naming the dropped entry. The file is in `~/Library/Logs/Claude-3p/` on macOS, `%LOCALAPPDATA%\Claude-3p\logs\` on Windows, and `~/.config/Claude-3p/logs/` on Linux.